`/security-review` is a Claude Code command, introduced by Anthropic on August 6, 2025, that runs an ad-hoc security analysis from the terminal before code is committed. It is entered inside Claude Code:

```
/security-review
```

Claude then searches the codebase for potential vulnerabilities and gives a detailed explanation of any issue that it finds.